Gareth volunteers at a library tech-help desk. A patron shows him that Claude for Android drafts her text messages but never lists an app to send them with, even though her messaging app is installed and working. Gareth searches inside the Claude conversation for some way to wipe temporary files.

The fix he wants is clearing the Claude for Android cache, a suggested step when sharing options don't appear for messages or emails. It is done in the Android device's settings, in this order:

1. Navigate to the device's app settings and select "Claude" from the list.
2. Select "Storage & cache."
3. Tap "Clear cache."

After that, the patron can ask Claude for Android to draft the message again and tap the message card to see whether her messaging app opens.